A new hire at a logistics startup has cloned the team's Python MCP server and been told to try its tools in the browser. He has a fresh terminal open and doesn't know what to type first.

The tool he wants is the MCP Inspector, the browser-based tester built into the Python MCP SDK, and starting it takes two steps in a fixed order. First he activates the project's Python environment; the project's README has the exact command for that. Then he runs `mcp dev` followed by the server file:

```bash
mcp dev mcp_server.py
```

Here `mcp_server.py` is the file that holds the server. The command starts a development server and gives him a local URL to open. Because `mcp dev` now starts version 2 of the inspector, his machine also needs Node.js 22.19 or later.